The head of investment operations at a pension fund asks whether large investors are using AI in spreadsheets for serious work. Two such users were quoted in Anthropic's February 5, 2026 finance article. Lloyd Hilton, Head of Hg Catalyst, called Claude in Excel powered by Claude Opus 4.6 "a significant leap forward." He said that from due diligence to financial modeling it takes unstructured data and, with minimal prompting, meaningfully automates complex analysis. Ben Letalik, Sr. Director, Digital Transformation & Innovation at BCI, which he described as one of Canada's largest institutional investors, pointed to Claude Opus 4.6's enhanced speed, precision, and capacity for complex tasks, giving multi-tab analysis in Claude in Excel as his example.